**Decision guide: which Claude Code security practice fits the situation**

Anthropic's guide "Scaling agentic coding across your organization" describes several security practices for Claude Code. Each entry below matches one to the moment it addresses.

**You are about to commit code.** Run the `/security-review` command from the terminal for an ad-hoc analysis. Its specialized security-focused prompt checks for common vulnerability patterns, among them SQL injection risks, cross-site scripting (XSS), authentication and authorization flaws, insecure data handling and dependency vulnerabilities.

**Claude Code is going to write authentication logic.** Do not leave it to improvise. Point it at a security pattern library, a repository of approved security patterns holding tested, compliant examples for it to follow.

**You want more than one kind of review.** Configure Claude Code for multi-layered analysis, which combines static analysis for common vulnerabilities, architectural review for security patterns and compliance checking against your internal policies.

**Your teams use different stacks.** Make detection context-aware, since the security considerations of a Go microservice, a Python Flask app and a Node.js application differ.

**Someone requests a new MCP server.** MCP is the Model Context Protocol, which connects AI models with external data sources and tools. Hold approval until a thorough assessment has examined data handling, API security, access controls and vendor security posture, using a standardized rubric that covers code access, data transmission and third-party dependencies.

**A new MCP server is headed for production.** Sandbox it first in an isolated environment, monitoring its data flow, API calls and security behavior to find potential risks before the main codebase is affected.